**Finding out where Claude models run on AWS**

Claude models reach AWS customers through more than one channel, and each channel answers the question of geographic availability differently. Two of those channels are Amazon Bedrock and AWS AI Factories.

On Amazon Bedrock, availability is organized by AWS Region. The Amazon Bedrock user guide shows which Claude models are offered in each Region, so a developer or architect who wants to know whether a given Claude model can be used in a given Region looks there. Consider a team that plans to run an application on Bedrock in a particular Region. Before committing to a Claude model, the team opens the Amazon Bedrock user guide, finds that Region, and confirms that the model appears among those available.

Claude via AWS AI Factories follows a different path for one model family. Access to Claude Fable models through AWS AI Factories varies by geography, which means a customer in one location cannot assume the same access as a customer in another. The details come from the customer's Anthropic account team, and that team is the contact for any question about Fable access on this channel.

The two cases differ in where the answer comes from. For Claude on Amazon Bedrock, the answer is published in the Amazon Bedrock user guide and can be looked up by Region. For Claude Fable models via AWS AI Factories, the customer gets the answer by asking the Anthropic account team.